**Microsoft 365 connector admin setup: which accounts it covers**

Admin setup for the Microsoft 365 connector in Claude concerns work and school accounts. These accounts require a Microsoft Entra tenant, and the setup authorizes the integration for that tenant. Personal Microsoft accounts are handled differently in two ways. They need no admin setup at all, and they aren't shown as an option on Claude's Team and Enterprise plans.